**Question:** I packaged my local MCP server as an MCPB desktop extension. Which option do I pick to list it in Claude's directory?

**Answer:** There's no option for it anymore. Desktop extension listings in Anthropic's directory are deprecated, and the directory no longer accepts local MCP servers packaged as desktop extensions (MCPB). The **MCP connector** type doesn't fit either, since it's for one remote MCP server submitted by URL. To distribute a local MCP server through the directory, include it in a plugin bundle, which is a plugin folder submitted from a GitHub repository that must be public before the listing goes live. In the developer portal at claude.ai/directory/manage, select **Submit new** and choose **Plugin bundle**.